**Here's a weird one. My Zoom contact center session on iOS works until the user switches to another app and comes back, and then it's broken. I assumed the SDK would notice those background and foreground changes by itself. Am I wrong?**

Going by the Zoom plugin for Claude, that assumption is mistaken. The plugin, a partner-built entry in anthropics/knowledge-work-plugins, has an iOS Common Issues page in its contact-center skill, and it attributes this problem to app lifecycle callbacks that are not forwarded to the SDK. The forwarding is something your app has to do.

The page's fix is to wire the app delegate's lifecycle methods to `ZoomCCInterface`, so that the lifecycle callbacks your app receives when it moves between background and foreground are passed on to the SDK.